A product manager at a bicycle retailer followed the steps to link Claude Code with Asana, and the attempt stopped with a short error code. She needs to know where to look. The `/asana-setup` command in the Asana plugin names two errors that can come up when connecting to Asana's V2 MCP server.

An `invalid_redirect_uri` error points to a redirect or port mismatch. The Redirect URL in her Asana OAuth app should be exactly `http://localhost:8080/callback`, and the `--callback-port` value in `claude mcp add` should be 8080 to match it. An `invalid_client` error points to a wrong client ID or secret, so the values to check are the Client ID and Client Secret copied from the Asana developer console. The command also instructs Claude to offer troubleshooting help for both errors once it has printed the setup steps.